A company sells a help-desk assistant that each customer runs through its own cloud provider. Long tickets outgrow their budget, and the team wants one approach everywhere: condense the early thread, resend the latest exchanges unchanged.

Keep-tail compaction, which summarizes older turns and keeps recent ones verbatim after the summary block, is offered widely on Claude's Messages API. It is in beta, under `compact-2026-09-04`, on these platforms:

- Claude API
- Amazon Bedrock
- Amazon Bedrock (bedrock-runtime)
- Claude Platform on AWS
- Claude Models on Google Cloud (Google managed)
- Microsoft Foundry, both hosted on Anthropic and hosted on Azure

The supported models differ by platform, so the team should check each customer's pairing. Claude Opus 5.6, for example, is supported on the Claude API but is not listed for Amazon Bedrock's Messages API or for Microsoft Foundry (hosted on Azure).